Localizing a large mobile app into many languages is a long, multi-step job for an automated agent. One agency tried it two ways. With its most capable model writing every token, the quality pleased clients but the bill did not. With a faster model alone, costs fell and the agent lost sight of the overall plan.

The advisor tool, which Anthropic launched in beta on the Claude API on April 9, 2026, targeted that trade-off. A faster executor model generated the bulk of the tokens, at executor-model rates, while a higher-intelligence advisor model gave strategic guidance mid-generation. For long-horizon agentic workloads, the stated result was quality close to that of the advisor model working solo. The claim was "close to" solo quality, and the executor rates covered most of the generation, not all of it. Requests needed the `advisor-tool-2026-03-01` beta header.